Amara handles IT for an architecture firm and tracks which department and cost center owns each Claude project area in a separate spreadsheet. The sheet drifts out of date, and she would rather store those labels on the areas themselves.

The Claude API's Create Workspace endpoint (`POST /v1/organizations/workspaces`, in the beta organization API) has an optional `tags` parameter for user-defined tags, given as string key-value pairs:

```json
{
  "name": "Bid Drafting",
  "tags": {"department": "sales", "cost_center": "4410"}
}
```

Values are strings, so the cost center number goes in quotation marks. Keys may not begin with `anthropic`. Amara had planned a key called `anthropic_owner`, and she renames it to `owner` before sending the request.